Knowing a prompt's size without sending it to Claude is possible on the Claude API. A developer submits the message for counting and gets back its total input tokens. Creating the message afterward might use a slightly different number of input tokens in some cases, so code that compares the two values should not require them to be equal. The call that provides this advance estimate is the token counting endpoint, listed in the API reference as `messages/count_tokens`.